**Reading the numbers: two sets of automation figures in the Brex case study**

Anthropic's case study on Brex, the financial platform that uses Claude in Amazon Bedrock for expense management, reports automation and time savings twice, with different numbers and different wording.

| | Headline figures | Second set of figures |
|---|---|---|
| Share automated | 75% of expense transactions | 60% of expenses |
| Hours saved for customers | 169,000 per month | about 73,600 monthly |
| Savings described as coming from | automation, on expenses and accounting | auto-generated receipts and expense documentation |

The headline pair appears in the list of what Claude helps Brex do. The second pair appears where the case study discusses how Brex's AI updates affected finance teams and employees. Anyone quoting these figures should keep each percentage with its own hours figure and its own description: 75% goes with 169,000 hours on expenses and accounting, and 60% goes with roughly 73,600 hours from auto-generated receipts and documentation.

Salary savings are also given at two scales. Across all Brex customers, the case study puts the total at $56.5 million in salary costs saved annually. At the scale of a single finance team, it says auto-generated receipts and documentation save an average of $21,500 in salary costs and 204 hours per year. The per-team hours are yearly, whereas both customer-wide hour figures are monthly.